The reporting pipeline in the Claude Cookbook notebook "Claude Skills for financial applications" (October 15, 2025) consists of three separate calls, each with its own prompt and one Skill: `xlsx`, then `pptx`, then `pdf`. The Excel file from the first step is not handed to the later steps. The PowerPoint and PDF prompts instead contain their figures as literal text, as in these lines of the slide prompt:

```text
• Revenue: $3.2M (+15% QoQ)
• Customers: 850 (+8.9% QoQ)
```